Charlotte AI AgentWorks is the custom agent development part of CrowdStrike Charlotte AI, CrowdStrike's Claude-powered agentic security analyst. According to the product's Claude Marketplace listing, AgentWorks lets any team quickly build, test, deploy and manage trusted security agents. Defenders work in natural language to set goals, define data and control agent behavior, and they do not need to write code.